**Q: A new rule just came out and my boss wants to know which of our internal policies have to change. I'm new to the claude-for-legal plugins. Is there a command for that?**

There is. In the regulatory-legal plugin of Anthropic's claude-for-legal repository, run `/regulatory-legal:policy-diff`. It compares, or diffs, a regulatory change against your policy library, which is the collection of internal policies the plugin indexes during setup. The output shows which internal policies the new rule impacts and what needs updating. As with everything the plugin produces, the result is a draft for attorney review and not a legal conclusion.